Could a new conversation record overwrite an older one with the same name? A developer at a travel-itinerary company gets that question from a customer who keeps transcripts in its own Amazon S3 bucket. With Enterprise Frontier Safeguards (EFS) on Claude Platform, the Terraform setup file rules it out for the transcripts role. Its policy, `anthropic-efs-transcripts-<bucket_name>`, allows transcript writes to `transcripts/*` under the source identity (the caller's purpose label) `anthropic-efs-transcripts`:

```hcl
Condition = {
  StringEquals = {
    "aws:SourceIdentity"                             = "anthropic-efs-transcripts"
    "s3:x-amz-server-side-encryption"                = "aws:kms"
    "s3:x-amz-server-side-encryption-aws-kms-key-id" = aws_kms_key.retention.arn
  }
  Null = { "s3:if-none-match" = "false" }
}
```

This condition sits on the `s3:PutObject` statement `TranscriptsWritesNamingTheKey`. Every write has to ask for SSE-KMS, name the bucket's key by its full ARN, and carry `If-None-Match`. Because of that header, S3 refuses a write onto a name that is already taken.